An owner troubled by selling online or stock first links a storefront or point of sale holding orders and stock, then an accounting ledger, and the recipe is `inventory-planner`. Two other headaches lead to `cash-flow-snapshot`: cash flow or invoicing (accounting ledger, followed by payments or point of sale) and general or unsure (mail, followed by an accounting ledger). These three rows come from the connector priority matrix in the `smb-onboard` checklist of Anthropic's Small Business plugin.